**Worked example: the disclosure clock for a Claude for Financial Advisors report**

The security policy of Anthropic's Claude for Financial Advisors plugin (SECURITY.md in the GitHub repository anthropics/claude-for-financial-advisors) follows coordinated disclosure. Reporters are asked to refrain from public disclosure until a fix has been released or 90 days have passed from the initial report, whichever comes first. A hypothetical case shows how the two conditions interact.

**Day 0.** A researcher who has validated a vulnerability in one of the plugin's skill definitions submits it through HackerOne. As the policy asks, the report describes the issue, lists the steps to reproduce it and explains the potential impact. The researcher has an idea for a fix, so the report includes that suggestion too. The 90 days count from this initial report.

**Case A: a fix is released on day 40.** The release comes before the 90-day mark, so it is the event that ends the requested period of non-disclosure. Anthropic says that it will publish a security advisory on GitHub after a fix is available.

**Case B: no fix has been released by day 90.** Here the time limit arrives first, and the request to hold back public disclosure ends once the 90 days have passed.

Case B is possible under the policy's own terms. The repository is described as a reference implementation that is not actively monitored. Although HackerOne reports reach Anthropic's security team, fixes to this repository are best effort, and the policy does not guarantee them.